During a design review, Omar is asked whether a token from the team's identity provider could be presented to Anthropic a second time and still be accepted. He does not want to guess.

The `check_jti` attribute answers part of it. In the Anthropic Terraform provider's `anthropic_federation_issuers` data source, `check_jti` is a read-only Boolean on each issuer. It shows whether the jwt-bearer exchange enforces JTI single-use, meaning replay protection, for tokens from that issuer.

```hcl
data "anthropic_federation_issuers" "all" {}

output "replay_protection" {
  value = { for i in data.anthropic_federation_issuers.all.items : i.id => i.check_jti }
}
```

The rest depends on the tokens themselves. The check applies only to assertions that carry a `jti` claim. Tokens without one are accepted without single-use enforcement, even when `check_jti` is true, so Omar also needs to inspect a real token for a `jti` claim.